Compiler errors pile up in a municipal permit-tracking system after its move to Claude's Java SDK v3, the release for API version `2026-10-21`. The complaints are about a missing getter and missing nested classes, and the developer wants to know where to look.

Java SDK v3 removes enums that served a required field with a single possible value, such as the nested class `BetaManagedAgentsTextBlock.Type`, whose only member was `TEXT`. Nearly all were the `type` of a class in these `com.anthropic.models.beta` packages: `agents`, `deploymentruns`, `deployments`, `dreams`, `environments`, `memorystores`, `sessions`, `userprofiles`, and `vaults`. Files that import from them are the ones to check first.

On the affected classes `type()` is gone. Read the field through `_type()`, which returns a `com.anthropic.core.JsonValue`:

```java
if (message._type().equals(JsonValue.from("agent.message"))) {}
```

An optional field, such as the `type` of `BetaManagedAgentsBashToolConfigParams`, still has its enum.